`OAuthTokenVerifier` is the type of the verifier passed to `requireBearerAuth` in the Model Context Protocol (MCP) TypeScript SDK v2. Its `verifyAccessToken` method checks a token by JWT verification or token introspection against the authorization server, throws an `OAuthError` for an unknown or expired token, and otherwise returns an `AuthInfo`. The `expiresAt` field is required, as tokens without an expiry are rejected. `verifyWithYourAuthServer` is a placeholder to replace.

```typescript
const verifier: OAuthTokenVerifier = {
  async verifyAccessToken(token): Promise<AuthInfo> {
    const claims = await verifyWithYourAuthServer(token);
    if (!claims) throw new OAuthError(OAuthErrorCode.InvalidToken, "Unknown or expired token");
    return {
      token,
      clientId: claims.clientId,
      scopes: claims.scopes,
      expiresAt: claims.exp,
      resource: new URL(claims.aud)
    };
  }
};
```